Revenue, growth rate and investment areas can be drawn from financial filings when a competitor is a public company. Keyword rankings, estimates of organic traffic and content gaps come from SEO tools; mentions, sentiment and share of voice come from social listening; and user sentiment comes from communities like Reddit, Discourse and Slack groups. Anthropic's Marketing plugin names all of these as secondary, third-party sources in its competitive-brief skill.